**Q: I'm on WSL and imported my MCP servers from Claude Desktop, but a couple didn't come across. Is that a bug?**

It may well be intended behavior. In Claude Code 2.1.333, this command changed on WSL:

```bash
claude mcp add-from-claude-desktop
```

As of that release, it skips a server when the server's values look like Windows paths, or when they use variables that aren't set. It names each server that it skips, so the output tells you which ones were left behind. The command also says which config file it imports from. Read the output for both pieces of information: the file it used, and the list of skipped servers.